"Eligible" is the status for both zero data retention (ZDR) and HIPAA when Claude searches the web, with two qualifications. Restrictions apply to Covered Models under ZDR. Also, tool versions that filter results with code by default, meaning `web_search_20260209` and anything later, are excluded from Legacy ZDR, EFS ZDR and HIPAA readiness by default because of that dynamic filtering, which `"allowed_callers": ["direct"]` switches off. These terms attach to a specific kind of call: a `/v1/messages` request carrying a `web_search` tool.